**Stripped the obsolete beta headers while migrating from Claude Opus 4.5 to Claude Opus 5.6. Anything left to change in how I call the SDK?**

One step remains. Look at each request and ask whether it still uses any beta feature. When it uses none, send it with the SDK's standard Messages method, which in Python looks like this:

```python
response = client.messages.create(...)
```

The same advice holds for code that starts from Claude Opus 4.1. Make the decision request by request, because the condition is that the request uses no beta feature at all. A request that adds a task budget, for example, is still using a beta feature and needs the `task-budgets-2026-03-13` beta header, so this step doesn't cover it.